**Q: When a reply hits the token limit, I've always torn down the runner and started a fresh one. Is that necessary in Java and PHP?**

No. Both beta tool runners for the Claude API can retry in place. Raising `max_tokens` through the setter inside the loop (`setNextParams()` in Java, `setMessagesParams()` in PHP) discards the truncated message, and the next iteration retries with the larger budget. A workable pattern starts at 1024 tokens, doubles up to a ceiling of 8192, and accepts the truncated response once the ceiling is reached.

```php
if ($message->stopReason === BetaStopReason::MAX_TOKENS->value) {
    $current = $runner->getParams()['maxTokens'];
    if ($current >= 8192) {
        break; // accept the truncated response
    }
    $runner->setMessagesParams(['maxTokens' => min($current * 2, 8192)]);
}
```

Java computes the new value with `Math.min(current * 2, ceiling)`.